**A tutorial says the runner compacts on the client. Still valid?**

*I'm following a guide that switches on client-side compaction in the Claude tool runner. I'm on Python SDK 1.0.0 and can't find the option anywhere.*

The guide is out of date for your version. The tool runner's old client-side compaction option is gone from Python 1.0.0, and also from the TypeScript and Ruby releases that send API version `2026-10-21`. Two replacements exist. Server-side compaction uses the beta `compact-2026-01-12` with a `compact_20260112` edit in `context_management`. On-demand compaction uses `compact_before_next_turn()` (`anthropic` 1.7.0 and later) or `compactBeforeNextTurn()` (`@anthropic-ai/sdk` 0.127.0 and later) with the beta `compact-2026-09-04`. On-demand compaction needs a newer release than 1.0.0, and it is limited to the models and platforms listed for that feature.